**Questions from a parent organization's admin about project reporting in Go**

The Usage and Cost Analytics API can group and filter reports by project and project tag. The feature is in beta and uses the header `analytics-usage-cost-2026-08-24`. These answers assume the Go SDK and a key that belongs to a parent organization, meaning one that has child organizations.

*What comes first when a report misbehaves?*
Confirm that the Go SDK is on its latest version. The same advice holds for the other SDKs and for the `ant` CLI.

*Can the parent key produce one report by project tag for every child?*
No. Grouping by project tag and filtering by project tag both fail with `400` under a parent organization's key. Send the request once per child, each time with that child organization's Analytics API key.

*Why did a request by project, with no tags involved, also return `400`?*
With a parent key, grouping or filtering by project fails when one of the organizations that the request reads lacks access to project tags. Name the remaining organizations in `OrganizationIDs`, leaving out the one without access. The field is `organization_ids` in the API, `organization_ids[]` in curl, `organizationIds` in Java, `organizationIDs` in PHP and `OrganizationIds` in C#. The API's other rules for parent organizations continue to apply.

*The request now succeeds, so why is `ClaudeProjectID` an empty string on all rows?*
Go shows a `null` project ID as `""`. The field, `claude_project_id` in the API, is filled only when the request groups by it. Add it as a grouping dimension and run the report again.